**Design note: External Storage and the Update Workspace endpoint**

The Claude API's beta Update Workspace endpoint (POST `/v1/organizations/workspaces/{workspace_id}`) can point a Workspace's safeguards data or transcript copies at an External Storage resource through `inference_data_privacy`, a field that requires the `efs-2026-10-01` value in `anthropic-beta`. A tool that automates these changes has three behaviors to plan for.

*A lifetime cap.* A Workspace can attach 100 different External Storage resources over its lifetime. At the limit the endpoint returns `storage_attach_limit_reached` with HTTP 400. Detaching does not free a slot, because detached storage counts until it is deleted.

*User profile binding.* The endpoint returns `storage_profile_still_required`, also HTTP 400, when the new storage is bound to a different user profile from storage the Workspace has attached, or from active or draining storage it once had for safeguards data. If the conflicting storage serves only transcripts, detaching it clears the error. Detaching safeguards storage does not, so the tool should direct the operator to a new Workspace.

*Races.* If another request changes the storage setting while ours is running, ours leaves the setting as it is and receives `storage_changed_concurrently` with HTTP 409. The tool should read the Workspace and resend only if the change is still wanted.

Besides the two 400 codes above, the handler should recognize the other 400 codes that name storage: `external_storage_not_available`, `human_review_on_with_external_storage`, `invalid_storage_arn`, `storage_capacity_reached`, `storage_not_attachable`, `storage_profile_mismatch`, `storage_verification_failed` and `transcripts_storage_required`.